**Seven asset classes checked against target**

US Large Cap, US Mid/Small, International Developed, Emerging Markets, Fixed Income, Alternatives and Cash are the seven asset classes used to check whether a client's holdings still match their target. For each one, a table records the target, the current allocation, the drift between the two and an action. That table is the Allocation Review step of `client-review`, a skill of the meeting-prep-agent plugin in Anthropic's anthropics/financial-services GitHub repository.